**Can a harmless-looking line like "be conservative" really hide bugs from me? I put it in my Claude Opus 4.8 code-review prompt just to keep the comments tidy.**

Yes, it can. Claude Opus 4.8 might follow that kind of instruction more faithfully than earlier models did. It might investigate the code just as thoroughly and identify the bugs, then withhold any finding that it determines to be below the bar your prompt set. You never see those findings, even though the model found them.

Other phrases with the same risk are "only report high-severity issues" and "don't nitpick." If you still want tidy output from a single pass, replace the vague wording with a concrete reporting threshold that says which bugs to report and which nits, such as pure style or naming preferences, to omit.